# Annotated Cloud Shell session: readying an older key for Claude

An Azure administrator wants an existing key of a supported type to become the customer-managed encryption key (CMEK) for Claude. These are the commands she runs, with her notes.

```bash
az ad sp show --id 8635ae1a-3e5d-44e8-a4ed-e0f614466f87 --query id -o tsv
```

*Creating Anthropic's service principal ended with an "already exists" error, so I'm fetching its `id` this way. The long value I typed is the client ID. The value that comes back is the one the role assignment needs.*

```bash
az keyvault key set-attributes \
  --vault-name <your-vault-name> \
  --name <your-key-name> \
  --ops wrapKey unwrapKey \
  --tags anthropic-org-<ORGANIZATION_UUID>=true owner=infra
```

*This stands in for creating a key. The placeholder in the tag is our Anthropic organization ID in lowercase. From here on, the key permits only `wrapKey` and `unwrapKey`. I appended `owner=infra` because `--tags` overwrites the tags on the current version, and anything I don't restate as `name=value` is lost.*

```bash
VAULT_ID=$(az keyvault show --name <your-vault-name> --query id -o tsv)

az role assignment create \
  --role "Key Vault Crypto Service Encryption User" \
  --assignee-object-id <sp-object-id> \
  --assignee-principal-type ServicePrincipal \
  --scope "${VAULT_ID}/keys/<your-key-name>"
```

*Tagging didn't give Anthropic any access, so a reused key needs the service principal and this role assignment just as a new key does. The first line stores the vault's resource ID. `<sp-object-id>` is the `id` from my first command. The scope ends in `/keys/<your-key-name>`, which ties the role to this one key instead of the whole vault.*